Every endpoint fails at once for a sports league's internal reporting app, and swapping in a fresh key makes no difference. Each call to Claude Platform's Compliance API returns a 400 of type `invalid_request_error` with this message:

```text
Compliance API is not enabled for this organization
```

The key is valid. The Compliance API is simply not enabled for the organization or parent organization that the key belongs to. All endpoints give this response until the API is enabled, and they give it again if an administrator turns the API off, which can break an app that used to work. The fix is to enable the Compliance API and resend. One exception applies: a linked Claude Console organization with Enterprise Frontier Safeguards keeps certain endpoints working while its parent organization's Compliance API is off.